A pending `server_tool_use` block for the Claude API's advisor tool (beta) is an advisor call that has no `advisor_tool_result` yet, and it needs a tool definition to run against. If the request that resumes the turn leaves the advisor out of `tools`, the API returns a 400 `invalid_request_error`. Include the definition whenever a call is pending, for example:

```json
{"type": "advisor_20260301", "name": "advisor", "model": "claude-opus-5-6"}
```